**A backup containing both the setup token and a connect token for our Claude Enterprise MCP tunnel got out. Do I run the leaked-token steps twice?**

No. The leaked-token steps cover one kind of exposed token. When both kinds could be exposed, check the guidance on when to respond to a compromise first. The same goes if anything else could be exposed, such as stored keys, a host, or an Owner's account, so find out what else the backup held.

One check comes even earlier: a **Beta** badge, a **Beta token**, or no **Connect tokens** section on the tunnel's page means starting with the research preview response.

For a single-kind leak, the steps are to revoke the token, check certificates and tokens, and deploy new connect tokens. The last step applies only to a connect token.